**Which link belongs in our on-call notes for rejected Claude API federation logins?**

*When a token exchange fails overnight, the logs only show a 401. I'd like whoever is paged to have one place to look.*

Give them the authentication history page in the Claude Console: `https://platform.claude.com/keys/workload-identity?tab=history`. It shows the deny reason for a failed exchange.

Your logs look empty because of how the error works. In Workload Identity Federation (WIF), a workload trades a signed identity token for a Claude API access token. A rejected trade can come back as HTTP `401` with an `authentication_error` and the message `Authentication failed`. That response is opaque, so it doesn't say what was wrong with the token. The notes should tell the responder to read the reason in the Console before changing any configuration.